A security analyst is asked to assess a new desktop AI tool that a program office wants to adopt. She wants records of activity in which any alteration would show, and she wants written material to bring to her agency's approval review. Anthropic states that Claude for Government Desktop gives security teams two things that match. The first is tamper-evident audit logs, meaning logs in which tampering can be detected. The second is documentation to support the agency's ATO process. The wording matters for her report: the documentation supports that process, and the process is described as the agency's own. Anthropic published these details on July 7, 2026, when it announced that Claude Code and Claude Cowork were in public beta in Claude for Government Desktop.